A release engineer named Amara triggers builds through an MCP server, a tool server connected to Claude Code. Her complaint is simple: a build takes a long time, and she has other changes she would like made in the same session rather than watching a stalled terminal.

MCP tasks, announced by Anthropic in public beta on Nov 6, 2026, address that wait. A long job on an MCP server, such as a report export or a build, no longer holds up the Claude Code session. The reason is that a tool call which the server runs as a task goes to the background immediately, leaving Claude free to continue, and its result returns when the job ends. For Amara this works in the Claude Code terminal, provided her server supports tasks and is connected on protocol revision 2026-07-28.